Claude Duet, Anthropic's research-preview agent powered by Opus 5.5, is messaged in its app by text or by voice, with no prompts or setup. The user's history stays in one thread. Claude Duet remembers what the user said before, and it returns finished work, such as a doc, a sheet or a deck, for the user to review.